Documenting a risk with Anthropic's Operations plugin means filling in seven fields. Description says what could happen. Likelihood and Impact are each graded High, Medium or Low, and Risk Level is Critical, High, Medium or Low. Mitigation states what is being done to lower the likelihood or the impact, Owner names the person responsible for managing the risk, and Status shows where it stands. Together these fields form the risk register format of the plugin's risk-assessment skill.